**`autoMode.environment` and `"$defaults"` in Claude Code 2.1.326**

`autoMode.environment` is a list that can be managed for Claude Code's auto mode, and it has built-in entries. Version 2.1.326 changed a managed list that lacks `"$defaults"` so that it replaces every built-in entry in Claude Desktop and Agent SDK apps too. Anthropic's changelog gives two remedies: add this entry to the list, or copy in the sensitive-target entries.

```
"$defaults"
```